**Every Claude Managed Agents example I see uses `claude-opus-5-6`. Is it Opus-only, or can I pick Sonnet or Haiku?**

Sonnet and Haiku models are supported too. Claude Managed Agents (beta) accepts these IDs in the agent's `model` field:

- **Sonnet:** `claude-sonnet-5-6`, `claude-sonnet-5-5`, `claude-sonnet-5`, `claude-sonnet-4-6`
- **Haiku:** `claude-haiku-5-5`, `claude-haiku-4-5-20251001`
- **Opus:** `claude-opus-5-6`, `claude-opus-5-5`, `claude-opus-5`, `claude-opus-4-8`, `claude-opus-4-7`, `claude-opus-4-6`, `claude-opus-4-5-20251101`

Two of these IDs carry a date suffix, `claude-haiku-4-5-20251001` and `claude-opus-4-5-20251101`, so copy them in full. Fable and Mythos models are supported as well. In Python, the model goes in `client.beta.agents.create()`.